**Keeping Claude's old approval from counting after a push**

An approving review from Claude can keep counting toward GitHub's required approvals even after someone pushes new commits, and it can stay counted until the review is dismissed. This matters when you are turning off Claude Approvals, Claude's pull request check on GitHub. To prevent it, begin the shutdown by going to each place where GitHub requires approvals and enabling **Dismiss stale pull request approvals when new commits are pushed**.